**Making one Claude Code hook fire for several tools**

To have a single hook respond to both the `Edit` and `Write` tools, list the names in one string in the hook's `matcher` field, the field that selects tools by name. On Claude Code v2.1.191 or later you can join them with a comma, as in `"Edit,Write"`. Versions before v2.1.191 passed the comma on to regex evaluation, and the hook's matcher never matched. The form that works on both older and newer versions uses the pipe character, `|`:

```json
"matcher": "Edit|Write"
```